Francesco Signoretti, Engineering Lead on HubSpot's Developer Experience AI team, said, "Claude Code has helped me become a better engineer." He also reported that an intern who had recently joined his team shipped updates to production much quicker than he had on joining HubSpot four years earlier. As AI continues to evolve, Signoretti expects his role to become more creative, with more time for system design and for understanding the ideal user workflow to develop.